A legal operations analyst has just hooked up her team's Slack and a patent search tool, and she wants the IP assistant to notice without anyone sitting through setup again. The ip-legal plugin in Anthropic's anthropics/claude-for-legal repository handles this with a flag on its cold-start-interview skill:

```
/ip-legal:cold-start-interview --check-integrations
```

This re-runs the availability check for five kinds of integration: the IP management system, patent research, legal research, document storage, and Slack. Claude then updates the `## Available integrations` section of the practice profile at `~/.claude/plugins/config/claude-for-legal/ip-legal/CLAUDE.md`. It does not re-interview the lawyer. The flag is meant for use after connecting or disconnecting an MCP, a connector to an outside tool, so she would run it again if the team later removed one.